**Claude Managed Agents environments: packages, names and deletion**

Claude Managed Agents environments, the reusable configurations that sessions reference, support six package managers: `apt`, `cargo`, `gem`, `go`, `npm` and `pip`. Packages are cached across sessions. An environment's name must be unique within its workspace. Environments can be listed, retrieved, archived and deleted with the standard verbs on `/v1/environments[/:id][/archive]`, but deletion works only when no sessions reference the environment.

```json
"packages": {"pip": ["pandas"], "npm": []}
```